For a Claude Developer API key that lives in a secrets manager and is rotated on your own schedule, the expiration choice designed for the job is **Never**. A key with a limited life uses either a custom date and time or one of four presets: 3 hours, 1 day, 7 days, or 30 days. Whichever you want, decide at creation on the Claude Console's API keys page, `platform.claude.com/keys/api-keys`, because the value is permanent once the key exists.